`basePath` and `assetPrefix` are both set to the same subpath in `next.config.ts` when a Next.js app using the Zoom Video SDK UI Toolkit is deployed under a subpath, following the Zoom plugin's `ui-toolkit/web` skill. API routes are then fetched with the full path, for example `/your-app-path/api/token`. The skill adds that an API returning HTML instead of JSON is a cue to check the basePath in the fetch URL.

```typescript
// next.config.ts
const nextConfig = {
  basePath: "/your-app-path",
  assetPrefix: "/your-app-path",
};
```